Where can someone see the Claude API at work inside an application that is deployable? Anthropic publishes applications of that kind on GitHub, under the anthropics account, at https://github.com/anthropics/claude-quickstarts. They are listed among the learning resources for Claude Platform, and the defining trait of the collection is that its contents are applications, built with the API, that a developer can deploy. The collection is called Claude Quickstarts.